**Q: Claude Desktop says "Couldn't connect to" my server and never offered to trust it. IT recently tightened our SSH config. Related?**

It may well be. Open **View details** on the message. If it reads "SSH host key verification failed", that matches what a user sees when `StrictHostKeyChecking yes` applies and Claude Desktop connects through the device's OpenSSH client. Under that setting, `ssh` refuses a host whose key it can't verify, and the app doesn't ask you to trust the key. Administrators can set it in the system-wide configuration file, such as `/etc/ssh/ssh_config`, and pair it with distributed host keys or a host certificate authority. Ask IT whether your server's key was included in what they distributed to your device.